Two federation issuers in one Claude Platform organization cannot both be called `github-actions`, because uniqueness of Workload Identity Federation (WIF) names is enforced per resource type within the organization. The same holds among service accounts and among federation rules. Spaces, underscores, dots and capital letters are ruled out, as is an empty string or anything longer than 255 characters. The character limits come from the pattern `^[a-z0-9-]+$`, which the `name` field must match.